The examples in the open-source Claude for commerce blueprint run over fictional data, while a real store has its own identity to put on its shopping or merchant agent. A developer who adapts the reference implementation by hand, instead of using the bundled Claude Code plugin, supplies that identity through three values: the brand name, the assistant name, and the voice.